# Visible costs and compounding returns in code modernization

Code modernization means moving software off legacy systems and onto modern programming languages, frameworks and architectures. Anthropic's Code Modernization Playbook describes an asymmetry in how such work pays off. The costs are often front-loaded and visible. The returns appear across several dimensions and compound over time. The playbook names four of them: increased speed and scale of development, risk reduction, improved knowledge preservation and financial gains.

Risk reduction includes security. Modern systems, the playbook says, incorporate current security practices and receive regular updates from active vendor and open source communities. Adopting the latest security practices and technologies better protects sensitive data and customer information from cyber threats, which the playbook describes as increasingly sophisticated.

Knowledge preservation concerns what developers are able to learn about a system they did not build. The playbook points to agentic coding tools, Claude Code among them, which can generate documentation when someone runs a single command or writes a single text prompt. That documentation gives new developers the context they need to understand and maintain systems effectively.

For financial gains, the playbook draws on outside research. It cites a Deloitte study, which it calls recent, suggesting that companies that embrace digital transformation initiatives have a 14% higher market value than those that don't. The figure applies to digital transformation initiatives as a category, and the playbook offers code modernization as one example of such an initiative.